The /draft-response skill of Anthropic's customer-support plugin names two research inputs that apply only if they are connected, written as the placeholders `~~CRM` and `~~support platform`. When `~~CRM` is connected, Claude is told to consult it for account details and plan level, contact information and key stakeholders, and previous escalations or sensitive issues. When `~~support platform` is connected, Claude consults it for related tickets and their resolution, known issues or workarounds, and SLA status and response time commitments.